**Q: A friend who uses Anthropic's Small Business plugin told me business-pulse will flag even a tiny Stripe dispute, while failed payments have to clear a minimum amount. Is she right?**

She is. In the business-pulse skill's risks scan, any new Stripe or PayPal dispute opened in the reporting window is always a watch-list item. Failed or pending payments from PayPal, Square or Stripe are flagged when they exceed 200 in the business's currency. The same scan has two more threshold-based triggers: a sent DocuSign envelope left unsigned for more than 3 days, and 5 or more Expensify expenses without receipts in the window.